**Q: If I uploaded a file to Claude with an expiry and that time has passed, will a message that mentions its ID just skip the document and answer the text part?**

No, the request fails. A Messages API request that references an expired Files API file doesn't go ahead without it.

This matters when you store file IDs for later use. A file gets an expiry when you pass `expires_in_seconds` at upload, and the returned object shows the resulting time in `expires_at`. Save that value along with the ID and check it before placing the `file_id` in a content block. Because the expiry can't be changed after upload, pick a duration long enough for every request you plan to make.